The redacted thinking trigger string forces Claude to return a redacted response when it is included in a message:

```
TRIGGER_REDACTED_THINKING_46C9A13E193C177646C7398A98432ECCCE4C1253D5E2D82641AC0E52CC2876CB
```

It is meant for development, to test how an application handles redacted thinking blocks, the encrypted blocks that replace raw thinking text when internal safety systems flag Claude's extended thinking. The Claude Academy course "Claude with Google Cloud's Vertex AI" presents it as a way to ensure error handling works correctly when redacted content shows up in production.